**Code Mode**

Code Mode is an experimental Claude Code feature that lets Claude make several tool calls in one step. Tools are what let Claude act in Claude Code and not just advise. With Code Mode, the work is split in two parts: Claude writes JavaScript that makes the calls, and Claude Code runs that JavaScript in your session.